**Uploading, renaming, updating and deleting media through Claude**

To upload a media asset, rename its public ID, update it, get its details or delete it, a Claude user can look to one set of tools: `upload-asset`, `asset-public_id-rename`, `asset-update`, `get-asset-details` and `delete-asset`. A sixth tool, `delete-derived-assets`, is listed separately from `delete-asset` and is named for removing derived assets. All six appear on the Claude marketplace listing of the Cloudinary connector, among its 22 tools.